Per-message effort, a Claude Messages API capability still in beta, sets a new effort level for later turns of a conversation while the request's top-level effort stays the same. A request opts in with the beta value `mid-conversation-output-config-2026-07-01`. Beta is its status on every platform that lists it, from the Claude API to Amazon Bedrock, Claude Platform on AWS, Google Cloud and Microsoft Foundry, and only select models support it. In the Python SDK the value goes in `betas`:

```python
client = anthropic.Anthropic()

response = client.beta.messages.create(
    model="claude-opus-5-6",
    max_tokens=4096,
    output_config={"effort": "high"},
    messages=[
        {"role": "user", "content": "List three steps for a database migration."},
        {"role": "assistant", "content": "1. Export. 2. Create the schema. 3. Import."},
        {"role": "system", "content": [], "output_config": {"effort": "low"}},
        {"role": "user", "content": "Shorten that to one sentence."},
    ],
    betas=["mid-conversation-output-config-2026-07-01"],
)
```